In January, a veterinary clinic paid a full year of insurance and a year of scheduling software up front. Its part-time bookkeeper, Anselm, needs each month to carry its share of those costs, and December is the one still open.

The `prepaid` entry type in the journal-entry skill of Anthropic's finance plugin does this. It covers amortization of prepaid expenses such as insurance, software and rent. The skill works from the prepaid amortization schedule and calculates the period's amortization for each prepaid item, so the policy and the software subscription each get their own amount. The entry debits expense accounts by type (insurance, software, rent and so on) and credits the prepaid expense accounts. Anselm would type:

```
/je prepaid 2024-12
```

If no ERP or data warehouse is connected, he provides the supporting schedule himself. A qualified financial professional should review the entry before posting.